**Design note: how far the verified-domain connector restriction reaches**

On the Claude Enterprise plan, "Restrict verified-domain connectors to your enterprise" allows only Claude accounts in the organization to connect supported services with an email address on a verified domain. Three boundaries define its reach.

**Organizational scope.** The setting covers the whole Enterprise. It is managed at the parent organization level, and every child organization falls under it.

**Connector scope.** Twenty-one connectors are supported:

- From Google: Gmail, Google Calendar, Google Docs, Google Drive, Google Sheets and Google Slides
- Others: Airtable, Asana, Atlassian, Box, Canva, Figma, HubSpot, Linear, Microsoft 365, Miro, Notion, Slack, Smartsheet, Tableau and ZoomInfo

The current list is shown in Organization settings > Organization and access. An admin who needs another connector covered can request it from Anthropic's support team.

**Identity scope.** Claude enforces the rule by confirming the email domain of the account being connected, and it learns that domain only if the service shares the account's identity during the connection process. Being on the list therefore doesn't guarantee that every connection is checked, since coverage follows the identity information that each service provides. Canva shows the gap: it is a supported connector, yet some Canva Education (.edu) accounts don't supply the identity details needed to apply the restriction.

**Behavior when the check is impossible.** Where the restriction can't be evaluated, the connection is allowed rather than blocked, and it proceeds as it normally would. Among supported connectors, such cases are few.